# Caching under pauses on Claude Sonnet 5 and Claude Opus 5

An agent session that waits on a person tests the lifetime of its prompt cache. When a pause outlasts the Claude API's 5-minute cache, the next request has to write the prefix again. The 1-hour duration avoids that rewrite at a higher write price, so its value depends on how often pauses occur.

Anthropic measured this on August 23, 2026, with a 20-issue triage job and pauses placed before a random share of turns. The Claude Sonnet 5 costs per session, with cache reads at $0.20 USD per million tokens, were:

| Turns paused | 5-minute cache | 1-hour cache |
| --- | --- | --- |
| None | $0.60 | $0.70 |
| 5% | $0.69 | $0.70 |
| 10% | $0.99 | $0.71 |

The 5% row understates the case for the longer duration, since the pauses in that draw happened to hit small prefixes. Computed from each session's turn-by-turn context sizes, the median break-even was about 3.3% of turns on Claude Sonnet 5. Later runs gave 3.1% to 3.2% on Claude Opus 5.5 and about 3.1% on Claude Sonnet 5.5.

Keep-alive requests are the other way to survive a pause: small calls with `max_tokens: 1` that refresh the 5-minute entry. On Claude Sonnet 5 they beat the 1-hour setting by 7.7% when 5% of turns were paused and roughly matched it at 10%. On Claude Opus 5 neither share showed a measurable difference. Both models paid more for keep-alives when a pause of 6 minutes or longer preceded every turn. For Claude Sonnet 5 and Claude Opus 5, choose the 1-hour duration over keep-alive requests.